**Q: I've been looking for agent status endpoints in the Zoom Contact Center API and assumed the path would be named after the Agent Statuses tag. Is it?**

A: It isn't. The tag is called Agent Statuses, but its 5 operations all use the path `/contact_center/system_statuses`, and their summaries call the resource a system status. According to the Contact Center reference in the Zoom plugin for Claude, GET on that path lists system statuses and POST creates one. Appending `{statusId}` selects a single status, which GET retrieves, PATCH updates and DELETE removes.

```
GET    /contact_center/system_statuses             listSystemStatus
POST   /contact_center/system_statuses             createSystemStatus
GET    /contact_center/system_statuses/{statusId}  getAStatus
PATCH  /contact_center/system_statuses/{statusId}  updateSystemStatus
DELETE /contact_center/system_statuses/{statusId}  deleteSystemStatus
```